**Decision guide: projects, skills, connectors, Enterprise Search, or Research?**

Claude has several features for organizing work and extending its reach. The need determines which one to choose.

**You want a lasting home for one body of work.** Create a project. Projects give you a dedicated workspace in Claude that holds persistent knowledge and custom instructions and supports collaboration with a team.

**You want Claude to follow a specialized workflow.** Use a skill. Skills are packages of instructions that teach Claude such workflows. Some are built in, including the ones for document creation, and you can also create custom skills yourself.

**You want Claude to work with the real data in your tools.** Add a connector. Connectors link Claude to tools such as Google Workspace, Slack, Notion, and many more. The Connector Directory is the place to browse the available tools and connect them.

**You want to find something across your organization's knowledge.** Use Enterprise Search, which provides a dedicated project for searching across an organization's knowledge sources.

**You have a question that needs many sources.** Use Research. This feature carries out systematic, multi-source investigations of the kind that would take a person hours or days by hand.

Two of these are easy to confuse. Enterprise Search is aimed at your organization's own knowledge sources and takes the form of a project dedicated to searching them. Research is aimed at an investigation, where the job is to work through multiple sources systematically.